A security lead named Tomás is evaluating a vendor's tool that runs on Claude. He wants his team to work with Anthropic's strongest models inside that tool, and he asks the vendor two things: whether data is retained, and whether anything watches for misuse.

The vendor can point him to zero data retention (ZDR) with Enterprise Frontier Safeguards (EFS), which Anthropic released in beta on December 17, 2026. According to Anthropic, eligible customers of a company building on Claude can get access to its most capable models within that company's products, with ZDR and with automated safety monitoring that helps detect sophisticated misuse. That covers both of his questions. It applies to Tomás only if his organization is an eligible customer and the vendor is eligible to offer it.